**`messages` in the follow-up request after a Claude tool call**

The `messages` array of a follow-up request carrying a tool result contains the full history: the original user message, Claude's previous response, then a user message with the `tool_result` block. The same `tools` and `tool_choice` are sent again. In this Anthropic Python SDK code, `prompt` is the original user text, `response` the first reply, `tool_use` its tool call block and `result` the tool's output:

```python
followup = client.messages.create(
    model="claude-opus-5-6",
    max_tokens=1024,
    tools=tools,
    tool_choice={"type": "auto", "disable_parallel_tool_use": True},
    messages=[
        {"role": "user", "content": prompt},
        {"role": "assistant", "content": response.content},
        {"role": "user", "content": [{
            "type": "tool_result",
            "tool_use_id": tool_use.id,
            "content": json.dumps(result),
        }]},
    ],
)
```